The repository for a veterinary appointment assistant has a tidy overview page describing how its Claude API tests work: balanced categories, a strict scorer, clean cases. A developer taking over the project reads it, likes what he sees and plans to tell his manager that the tests can be trusted.

That overview is a description, and an audit needs the thing itself. When auditing an eval (the cases, harness and grader used to score a Claude-powered feature), Claude Platform's eval guidance says to look at the eval's actual code, config and data for each check, not its README.

In practice he opens the harness and the grader and reads them end to end, since both are code. He opens the configuration that the runner really loads. He loads the case file with a script and counts the categories himself, instead of repeating the balance that the README claims.